A contracts manager at an engineering consultancy learns that IT now manages staff desktop settings from a page that Anthropic hosts. She asks whether Anthropic's terms now reach the employees' chats too.

The page is the Enterprise Admin Console for Desktop 3P (**Organization settings** on claude.ai), used to manage Claude Desktop on third-party (3P) mode, in which inference runs through a configured provider. The answer depends on that provider. When the consultancy accesses Claude through Google Cloud's Agent Platform, Amazon Bedrock, Microsoft Foundry or a compatible gateway, Anthropic's Commercial Terms of Service apply only to its use of the console, unless it and Anthropic have mutually agreed otherwise. When it uses Claude Platform on AWS or Claude Models on Google Cloud (Anthropic managed), the Commercial Terms also govern the users' conversations. Her first step is to ask IT which provider is configured.